**Skip issuer metadata validation (MCP Inspector)**

**Skip issuer metadata validation** is an option in a server's OAuth Settings in the MCP Inspector web client. Its intended use is narrow. It is only for an authorization server that you trust and that is known to publish a non-matching issuer. The multi-tenant endpoints of Microsoft Entra ID are an example of such a server.